"Cost cut firm, mean quality comparable within noise, NOISIER than baseline" was the honest verdict on one measured Claude cost migration on a frontier-hard eval. The chosen model and effort setting had scored 11 of 20 when it was selected, but its scores varied too much on fresh runs to satisfy a stability requirement set beforehand. Reporting the selection round as the result would have hidden that. An eval-driven cost search takes its headline from those later runs, the pre-registered confirm.